# Sorting a refused EFS save by wording, role names and platform

When a workspace save with a customer-owned Amazon S3 bucket fails under Enterprise Frontier Safeguards (EFS, in beta), three observations narrow the fix.

**Wording.** A Claude Console dialog lists failed checks. Fix any check other than "Another organization's External Storage" and save again, or ask your Anthropic account team if the cause is unclear. An empty list, with a bucket chosen under **Safety Case and Transcript storage** and no mention of Human Review, counts as a refusal under that setting. A Human Review error points to Anthropic's approval to turn it off, which comes when an Organization Admin accepts the terms (ask the account team if none appear). It can also point to an organization policy requiring Anthropic Human Review, which an admin must change and which might mark the EFS card **Ineligible**.

**Role names,** for refusals under **Safety Case and Transcript storage**:

| IAM roles | Action |
| --- | --- |
| Fixed, like `anthropic-efs-ingest` | Don't retry or update with the setup file. Select a new bucket under this setting and **Sealed Safety Data storage**, then save. Don't run a dialog file with fixed names; contact the account team. |
| Not fixed | Fix the listed checks and save. Contact the account team if the only failure is "Another organization's External Storage", or the message says the bucket can't store Cases and transcripts or storage can't be attached for transcripts yet. |

**Platform.** On Claude Platform on AWS, a fixed-name bucket means asking the account team before any other step. On Claude Platform, choosing **Not copied to your storage** under **Safety Case and Transcript storage** saves **Sealed Safety Data storage** alone. Contact the account team if that choice is missing.